**Blank reasoning panel in my chat app**

*First week with the Claude API. I built a "show reasoning" panel, and it's always blank. Each thinking block comes back with a long signature string, yet its `thinking` field contains nothing. Did I break something?*

Nothing is broken. The `display` setting inside the `thinking` parameter controls whether thinking text is returned, and many Claude models default to `"omitted"`. In that mode, the API sends thinking blocks that carry a signature and no text, which matches what you see. To get readable text for your panel, add `display` with the value `"summarized"` to the `thinking` object you send:

```json
"display": "summarized"
```

Defaults vary by model, so setting `display` explicitly spares you from depending on them.